A graduate student has one free weekend to rerun a published example of a language model task. He does not want to spend it hunting for datasets or writing his own scoring code, and he wants to know which file to open first.

For the guides in the Capabilities section of the Claude Cookbooks (the `capabilities` directory of anthropics/claude-cookbooks on GitHub), the procedure has two steps. He navigates to the directory of the guide he wants, for example the one for "Text-to-SQL with Claude", and follows the instructions in its `guide.ipynb` file.

Each guide is self-contained: it includes all the code, data, and evaluation scripts needed to reproduce its examples and experiments. The repository's main README adds one prerequisite, a Claude API key, for making the most of the examples, and notes that the code is primarily written in Python.